The self-assessment template in the `performance-review` skill, part of Anthropic's human-resources plugin, has six sections: Key Accomplishments, Goals Review, Growth Areas, Challenges, Goals for Next Period and Feedback for Manager. Key Accomplishments asks for the top 3-5 accomplishments of the period, each described by its situation, the person's contribution and a measurable impact. Goals Review is a table that marks every goal from the last period as Met, Exceeded or Missed, with evidence. Goals for Next Period are to be specific and measurable.